**`NODE` in `egress-check.sh` for pods and containers**

`NODE` tells the egress check script which node or host addresses a self-hosted Claude Code runner in a pod or container must not reach. The script belongs to the setup of the self-hosted Agent Proxy, which is in public beta. Set `NODE` before every run, after the pod or container is running. List the addresses of its node or host, with each IPv6 address there except `::1`, and drop prefix lengths. End the value with an open port:

```bash
NODE='10.0.0.5 fd00::5 fe80::1%eth0 10250'
```